A developer building on Claude's browser use tool or computer use tool can start from a class made for that tool. There is one class per tool, and the pair appears in two of Anthropic's SDKs, Python and TypeScript. Both classes were in beta when the Claude changelog described them on October 7, 2026.